How your AWS account was created can decide whether EFS customer-owned storage on Amazon S3 (Enterprise Frontier Safeguards, beta) needs a policy exception for Anthropic. In most cases you ask whoever manages your AWS organization's policies: when no resource control policy (RCP) denies AWS STS actions to principals outside the organization, the step is skipped. One case is already settled. An account made with **Sign up for AWS (new)** needs the exception, because AWS manages its organization's policies and they include the RCP `ManagedAccountResourceControlPolicy`, whose relevant statement is `DenyAnyoneOutsideMyOrgAndAWS`.